Workspace settings aren't copied when an admin creates a new Claude workspace to separate zero data retention (ZDR) traffic on the Claude API, Claude Platform on AWS, or Claude Models on Google Cloud (Anthropic managed). Before using it, look at its spend and rate limits. If you rely on US-only inference, look at its data residency settings too. A company whose ZDR terms were signed outside the Verification Portal should talk to its Anthropic account team before any traffic goes through the new workspace.